**The `matcher` field is case-sensitive in Claude Code hooks**

A `matcher` is the pattern in a Claude Code hook configuration that is compared with the tool name. Matchers are case-sensitive. When a hook doesn't fire, check that the pattern matches the tool name exactly, capitalization included. This entry targets the `Edit` and `Write` tools:

```json
"matcher": "Edit|Write"
```

A lowercase `edit|write` differs in case from those tool names, so it wouldn't match them.